**Q: Everything we build lives on AWS, and I see two ways to use Claude there. Whose data rules govern each one?**

Anthropic's policy governs Claude Platform on AWS, while Amazon Bedrock's own policies govern Bedrock.

On Claude Platform on AWS, Anthropic is the data processor, and data is retained under the same policy as on the first-party Claude API. Zero data retention (ZDR) is available on request through your Anthropic account representative. HIPAA readiness is available too, subject to that platform's requirements.

On Amazon Bedrock, the cloud provider is the data processor. The equivalent controls are found in Bedrock's data retention and compliance policies, so consult those when Claude is reached through Bedrock.